`enrollment.actor.type` guards the Python loop over Claude Academy enrollments, the member-and-course records that the Admin API lists for Claude Enterprise organizations without HIPAA readiness enabled. Anthropic can add types of actor, so compare it with `user_actor` before touching `user_id`:

```python
for enrollment in enrollments:
    if enrollment.actor.type == "user_actor":
        print(
            f"{enrollment.actor.user_id}: {enrollment.course_id} "
            f"({enrollment.status.type}, {enrollment.updated_at.isoformat()})"
        )
```

Each printed line shows the user, the course, the status type and the `updated_at` time. `enrollments` is the result of `client.organization.academy.enrollments.list(...)`.